The key ARN is one of two values that change hands during setup of Claude customer-managed encryption keys (CMEK) with AWS KMS. It goes to whoever adds the key in Claude. In the AWS KMS console, it is copied by opening the new key under **Customer managed keys**; with the AWS CLI, it is the `KeyMetadata.Arn` value in the output of `aws kms create-key`. The other value, the Anthropic organization ID, goes to whoever creates the key in AWS.